While drafting a newsletter on government technology, a trade journalist pauses over one sentence. He wants to say whether Anthropic's top security model is new to Amazon's government cloud or has been offered there before.

It is new. Anthropic's announcement of November 30, 2026 marked the first time that Claude Mythos was available in AWS GovCloud (US). Anthropic calls Claude Mythos its most advanced cybersecurity model, so the journalist should attribute that description to the company.

The version offered is Claude Mythos 5.2, available to verified organizations through Amazon Bedrock. He should not extend "first time" to the other two models named in the announcement, because Claude Opus 5.5 and Claude Sonnet 5.5 were already generally available in AWS GovCloud (US) on that date.